# Glossary: the vocabulary of dynamic workflows in Claude Managed Agents

These terms apply to Claude Managed Agents, which is in beta.

**Dynamic workflows.** The feature that allows an agent to write workflows and start runs of them. The `workflows` setting, inside the agent's `multiagent` block, switches it on or off. The C# and Go SDKs spell these names `Workflows` and `Multiagent`.

**Workflow.** A program, written by an agent, whose job is to run many agents and combine what they return.

**Workflow run.** One execution of one workflow. The workflow is the code, and the run is that code being carried out.

**Phase.** A named stage of a run, for example "Read the contracts" or "Reconcile the findings." A workflow can split its work into phases, and phase events are how you track a run's progress.

**Agent thread.** The session thread in which one of the run's agents works. Every agent in a run gets its own, and the server creates each thread when the workflow needs it. The prompt that the agent works on comes from the workflow program.

**Inline agent.** An agent in a run that the workflow program defines itself.

**Predefined agent.** An agent in a run that you listed ahead of time under `workflows`. The name of that list depends on the SDK language:

| SDK language | List name | Parent setting |
|---|---|---|
| Java, PHP | `predefinedAgents` | `workflows` |
| C#, Go | `PredefinedAgents` | `Workflows` |
| Other languages | `predefined_agents` | `workflows` |

A run's agents can be of either kind, inline or predefined.